**Q: Our config file stores a Claude model alias, but I'd like to log the actual model ID it points to. Can the API tell me that, or do I need my own lookup table?**

The API can tell you. Send the alias to the Get a Model endpoint of the Claude Models API, `GET /v1/models/{model_id}`, putting the alias in the place of `model_id`. The response has two uses: finding information about a specific model, and resolving a model alias to a model ID. For your logging, read the `id` field of the `ModelInfo` object that comes back. The same response also carries other details about the model, such as its `display_name`, its `lifecycle` and its `capabilities`.